**How to route a Docker Compose install of self-hosted Claude Managed Agents through a Claude API–compatible gateway**

These steps apply when the model gateway that you run accepts the same requests as the Claude API and uses a single long-lived credential. No provider change is needed: the server stays on the default `anthropic` provider, and environment variables redirect its model calls.

1. **Edit `.env`.** Set `ANTHROPIC_BASE_URL` to the gateway's address. Set either `ANTHROPIC_API_KEY` or `ANTHROPIC_AUTH_TOKEN` to the credential that the gateway expects. These variables belong in `.env`, not in your shell.

2. **If you chose `ANTHROPIC_AUTH_TOKEN`, delete `ANTHROPIC_API_KEY` from `.env` in the same change.** With the key left in place, the server sends the key to the gateway instead of the token.

3. **Prepare the gateway before applying the change.** It has to pass streamed replies along as they arrive, or long replies can fail. In Claude API requests, it also has to forward the complete `anthropic-beta` header and the `thinking.block_binding` request field, which let models keep their earlier thinking. It must not add `cache_control` breakpoints under the default provider.

4. **Apply the change.** A restart doesn't reread `.env`, so use `docker compose up -d`. Values in your shell override those in `.env`, so unset the three variables for the command:

```bash
env -u ANTHROPIC_BASE_URL -u ANTHROPIC_API_KEY -u ANTHROPIC_AUTH_TOKEN docker compose up -d
```

Use that same `env -u` prefix in front of every later `docker compose` command.